Beatriz, who manages developer tools at a manufacturing firm, has been blocking claude.ai connectors in Claude Code one at a time by display name. Her block list keeps growing, and what she actually wants is none of them.

Claude Code has a setting for that, `disableClaudeAiConnectors`. It turns off all the claude.ai connectors that Claude Code fetches itself. It fits better than her workaround, which relies on `serverName` entries in `deniedMcpServers` such as `{ "serverName": "claude.ai Slack" }`. Each of those entries covers one exact display name, display names can change, and `serverName` matching isn't a security control.

Beatriz should note the scope: the setting concerns connectors Claude Code fetches on its own. Controls for connectors in cloud and desktop app sessions are covered separately under "How connectors reach Claude Code".